A multiplayer game studio generates quest text with the Claude API from a Go matchmaking service and a Rust world server. Both teams want to detect the monthly spend cap, and both search in vain for the class name that a Python colleague mentioned, `anthropic.EnforcedSpendLimitReachedError`.

Their SDKs name the error code `enforced_spend_limit_reached` differently. Go has `anthropic.ErrorCodeEnforcedSpendLimitReached`, and Rust has `ErrorCode::EnforcedSpendLimitReached`.

The same values serve for streaming. After a stream starts, a failure comes as an error event, delivered as `*anthropic.Error` in Go and `StreamError::Event` in Rust. Such an event can carry an error code, though it doesn't always. The Go service reads it with `ErrorCode()` and compares the result with `anthropic.ErrorCodeEnforcedSpendLimitReached`. The Rust server calls `error_code()` and compares with `ErrorCode::EnforcedSpendLimitReached`. Both should run the latest version of the SDK.